Priya runs the platform team at a logistics company and is setting up self-hosted sandbox environments for sessions through the Claude API. Reading the beta Environments API reference, she finds an endpoint that records a heartbeat for a work item and wonders whether her team has to write code that calls it.

They do not. The Record Heartbeat endpoint looks like this:

```
POST /v1/environments/{environment_id}/work/{work_id}/heartbeat
```

Calls to it are made automatically by the pre-built environment worker that comes with the SDKs and the CLI, which orchestrates sessions running in self-hosted sandbox environments. Anthropic's documentation lists the endpoint for reference only and says developers need not invoke it directly. If Priya's team runs the pre-built worker from an SDK or the CLI, the heartbeat requests are already handled, and she can drop that task from her plan.